**A budget spreadsheet with one discount for every model**

While forecasting costs for a travel-planning assistant, a developer applies one flat discount to all repeated input, whichever Claude model is under consideration. The comparison comes out wrong.

Repeated input served from Claude's prompt cache is billed as a cache read. That price is never more than a tenth of the input price, but the multiplier depends on the model:

| Model | Cache read price |
| --- | --- |
| Claude Haiku 5.5 | 0.1x input |
| Claude Opus 5.5, Claude Sonnet 5.5 | 0.05x input |
| Claude Fable 5.1, Claude Fable 5.2 | 0.025x input |

The spreadsheet needs a separate read multiplier per model, applied to that model's input price. The figure also matters when pricing keep-alive requests, extra requests that refresh the 5-minute cache, because each costs little more than a cache read.